Release days at a small agency depend on one engineer who runs the same sequence of steps by hand for each client app. He wants that sequence automated, checked for mistakes before it runs, and easy to follow while it is going. He would like his agent to help at each stage.

The Expo connector, available on the Claude marketplace, has a CI/CD workflows feature. CI/CD stands for continuous integration and continuous delivery, the practice of automating the steps between a code change and a release. The feature lets the agent create, validate, run and monitor Expo workflows and job logs.

Those four verbs match his needs in order. A workflow can be created, validated, and run, and then the workflow and its job logs can be monitored. He adds the Expo connector with the "Add to Claude" option on its listing.